To add an instruction such as "Please be concise." after a tool result in the Claude Python SDK's beta tool runner, first skip turns whose stop reason isn't `tool_use`. Then obtain the result, and if it isn't `None`, record three items in order: Claude's message, the result, and your follow-up. All three are needed because the runner treats history as yours once you call `append_messages()`.

```python
for message in runner:
    if message.stop_reason != "tool_use":
        continue
    tool_response = runner.generate_tool_call_response()
    if tool_response is not None:
        follow_up = {"role": "user", "content": "Please be concise."}
        runner.append_messages(message, tool_response, follow_up)
```